# Briefing: Centralized Management for Claude

On November 5, 2026, Anthropic announced that centralized management for Claude was available in beta. The release was aimed at IT teams and admins, and it was listed for two account types, Enterprise and API.

**The parent organization.** The feature is built around the parent organization, which represents a company across its Claude Enterprise and Claude Platform organizations. Centralized management gives this parent its own admin console, located at admin.claude.com.

**What moves to the parent.** A company handles four things once in the parent console instead of repeating them in each organization:

- single sign-on (SSO)
- directory sync (SCIM)
- domain verification
- groups

For a company with several Claude Enterprise and Claude Platform organizations, the work on these four items therefore takes place in a single console.

**What stays where it was.** Centralized management does not merge the organizations. Each one under the parent keeps its own members, its own roles, its own settings and its organization-level security controls.

**How the two levels fit together.** The arrangement divides administration into two layers. The parent console at admin.claude.com holds sign-on, directory sync, domains and groups for the company as a whole, while the individual organizations retain membership, roles, settings and the security controls that apply at their own level. This division describes the feature as Anthropic presented it at the beta launch in November 2026.